**Answering an admin who doubts where the data is**

An administrator who is unconvinced about where the Claude Office add-in stores its data can be shown the location and left to look, as no tool has to be run to read the folder. That is the approach recommended by the claude-for-msft-365-install plugin's export-data guide. Anyone who needs the paths can get them from the help text of the plugin's two export scripts, through `Get-Help` for `export-addin-data.ps1` on Windows and `--help` for `export-addin-data.sh` on macOS.